**I put a `string[]` docblock on an array property, yet the Claude PHP SDK's structured outputs schema shows only `{"type":"array"}`. Shouldn't it describe the elements?**

Not for scalars. Arrays such as `string[]` and `int[]` come out as an unconstrained `{"type":"array"}`. The PHP SDK adds `items`, the schema for an array's elements, only when those elements are a nested `StructuredOutputModel`. You can declare that type with `#[Constrained(itemClass: MyModel::class)]` or with a `/** @var MyModel[] */` docblock:

```php
use Anthropic\Lib\Attributes\Constrained;
use Anthropic\Lib\Concerns\StructuredOutputModelTrait;
use Anthropic\Lib\Contracts\StructuredOutputModel;

class Address implements StructuredOutputModel { use StructuredOutputModelTrait; public string $street; }

class Profile implements StructuredOutputModel
{
    use StructuredOutputModelTrait;

    #[Constrained(itemClass: Address::class)]
    public array $addresses;

    /** @var Address[] */
    public array $previousAddresses;
}
```

Both properties receive an `items` schema based on `Address`.